**Instructions and Memory in SSH and WSL sessions**

**Instructions** and **Memory** can appear on the **Environment** card of an SSH or WSL session in Claude Desktop's Code tab. The card is one of those in the session details panel, which sits beside the chat. If it shows the two entries, you can view both of them. Either one may be view-only in these sessions. In that case, ask Claude to make the change for you.